PDF Tools, listed in the Claude marketplace, has different outputs for different kinds of PDF. For supported born-digital page ranges, it converts content to deterministic Markdown with explicit coverage gaps, and its tool list includes `convert_pdf_to_markdown`. For scanned or image-heavy documents, it renders full pages or bounded regions to PNG so that host or model vision can be used on them.